How large is the pet insurance business, and how fast is it growing? A corporate strategy manager needs figures her board can check. The `sector-overview` skill, from the market-researcher plugin in Anthropic's anthropics/financial-services repository, sets out what the market size and growth part of a report should contain. It calls for the total addressable market (TAM) together with its source. It asks for historical growth expressed as a 5-year CAGR, meaning compound annual growth rate, and for a forecast growth rate stated with its key assumptions. It also calls for market segmentation by product, geography, end market and customer type. With those four items, her board can see where the market figure came from, how the past compares with the forecast, what the forecast depends on and how the market divides into segments.